"The top-level organization is missing from the list," reports a developer at a retail chain on Claude Enterprise. She is creating an Admin API key in Claude Console for an internal audit-reporting tool, sees only the organizations linked beneath the parent, and is about to file a bug.

Nothing is broken. A Claude Enterprise parent organization exists to centralize identity across all linked organizations. It carries no workloads and does not appear in Claude Console at all, which is why it can't be picked when creating an Admin API key. Claude Console only ever shows the Claude Console organizations linked under the parent.

To call the Compliance API she has two routes. The primary owner or an organization owner can create a Compliance Access Key in claude.ai for full access, or an organization admin can create a Console Admin API key for Activity Feed access.